**Environment order for cloud sessions started in the terminal**

When several cloud environments are available, the Claude Code CLI decides in this order:

1. The environment you picked explicitly.
2. The Anthropic-hosted environment, if one is on your list.
3. The first listed environment that is not a bridge environment.

Bridge environments get skipped in step 3; Remote Control registers them as stand-ins for your own computer, and they are not cloud environments. To make the explicit pick in step 1, run:

```text
/remote-env
```